An advisor sees that a proposed allocation would have beaten the client's current one over past years, and she is tempted to read that as a sign of what lies ahead. The portfolio-rebalance-review skill in Anthropic's Claude for Financial Advisors plugin tells Claude to state plainly that its current-against-proposed performance comparison, Step 4b, is history, not prediction. How the proposed allocation would have behaved over a period that has already happened is not a claim about how it will behave. The results are folded into the Before / After section of the drift analysis, alongside the allocation comparison already there. The same caveat must carry into the Step 5 rebalance rationale memo wherever that memo cites these figures, so a person reading only the memo also meets the warning.